A shipyard keeps its infrastructure on AWS and wants the engine manuals that mechanics upload to its repair agent to land in a bucket called `yard-manuals`. On a self-hosted Claude Managed Agents server, the Files API can store file contents in Amazon S3. The settings file needs these values:

- `store.backend: postgres`, which the `s3` file store requires.
- `files.store.backend: s3`, which turns the Files API on.
- `files.store.s3.bucket: yard-manuals`, the name of the bucket.
- `files.store.s3.region`, the bucket's AWS Region.

The Region defaults to the value of `AWS_REGION`. The shipyard's servers don't have that variable, so the setting is required for them.

AWS credentials never go in the settings file. The server reads credentials from environment variables, or from the identity that the cloud attaches to the host.